# How to combine web fetch with your own tool in the Python SDK

The Claude API accepts server tools (run by Anthropic) and client tools (run by you) in a single `tools` array. Here, web fetch is declared with `type`, `name` and `max_uses`, while the user-defined `run_command` tool has `name`, `description` and `input_schema`.

```python
import anthropic

client = anthropic.Anthropic()

tools = [
    {"type": "web_fetch_20250910", "name": "web_fetch", "max_uses": 5},
    {
        "name": "run_command",
        "description": "Run a shell command on this computer and return its output.",
        "input_schema": {
            "type": "object",
            "properties": {
                "command": {"type": "string", "description": "The command to run"}
            },
            "required": ["command"],
        },
    },
]
messages = [
    {
        "role": "user",
        "content": "Summarize https://example.com/article and run uname -a to tell me what system this is on.",
    }
]

response = client.messages.create(
    model="claude-opus-5-6", max_tokens=4096, tools=tools, messages=messages
)

tool_results = [
    {
        "type": "tool_result",
        "tool_use_id": block.id,
        # Run your tool here; this is a fixed string.
        "content": "Linux demo-host 6.8.0-52-generic x86_64 GNU/Linux",
    }
    for block in response.content
    if block.type == "tool_use"
]

if response.stop_reason == "tool_use" and tool_results:
    continuation = client.messages.create(
        model="claude-opus-5-6",
        max_tokens=4096,
        tools=tools,
        messages=[
            *messages,
            {"role": "assistant", "content": response.content},
            {"role": "user", "content": tool_results},
        ],
    )
    print(continuation)
else:
    print(response)
```

1. Build results only for blocks whose type is `tool_use`. The filter skips `server_tool_use` blocks, which you do not answer.
2. Continue when the stop reason is `tool_use` and there is at least one result. Pass the same `tools`, then the earlier messages, the assistant content and the results.
3. Read `continuation.content`. If Claude called `web_fetch` directly alongside `run_command`, the fetch was deferred, and its `web_fetch_tool_result` now opens the list. The block's `tool_use_id` is the `srvtoolu_` id from the first response. New content follows, and the continuation has its own `stop_reason`, for example `end_turn`.

No separate branch is needed when the response contains only client calls, because such a turn goes through the same continuation.